# Comparison: Three Vulnerability-Finding Efforts Using Claude

Anthropic reported in 2026 on vulnerability-finding work involving Mozilla, the Government of Alberta, and the companies Comcast and Booz Allen. The three efforts differ in the models used and in the software examined.

| | Mozilla | Government of Alberta | Comcast and Booz Allen |
|---|---|---|---|
| Date of Anthropic's article | March 6, 2026 | July 6, 2026 | October 6, 2026 |
| Models | Claude Opus 4.6 | Both Opus and Sonnet models | Claude Mythos-class models |
| Route | Partnership with Anthropic | Claude Code | Project Glasswing |
| Software examined | Firefox | Government systems | The companies' codebases |

**Mozilla.** Anthropic's article "Partnering with Mozilla to improve Firefox's security" gave a count: 22 Firefox vulnerabilities found by Claude Opus 4.6 in two weeks, with a high-severity rating on 14 of them. Proofs-of-concept, which demonstrate a flaw, and candidate patches were produced for Mozilla.

**Alberta.** This is the public-sector case. As of the July article, Anthropic said, the Government of Alberta had been running Claude Code with two model families, Opus and Sonnet, to review its systems, locate cybersecurity vulnerabilities, and fix them.

**Comcast and Booz Allen.** Here the point of comparison was existing tooling. Anthropic reported that the two security teams, working through Anthropic's Project Glasswing, used Claude Mythos-class models to find, validate, and fix vulnerabilities that their existing scanners had missed. The work included finding exploit chains, which are sequences of weaknesses that an attacker can combine into one attack.